**Are past runs of a Claude Code scheduled task just read-only logs? Last night's run made changes I'd like to turn into a PR and ask a follow-up about.**

They're more than logs. On the detail page of a Claude Code cloud scheduled task (research preview), clicking a run opens it as a full session. There you can see what Claude did, review the changes, create a pull request, or continue the conversation, so both things you want are available.

For housekeeping, the **⋯** menu next to the session title lets you rename, archive, or delete that run's session. Note that archiving the session of a run that succeeded changes the run's status to **Cancelled**.